The Files API addresses payload growth in multi-turn conversations and agentic workflows that involve images. Every Claude API request in such a workflow resends the whole conversation history, so a base64-encoded image contributes its full bytes on each turn. Request size and latency can rise significantly as the exchange lengthens. An uploaded image is instead cited by its `file_id`, the identifier that the upload returns, and payloads stay small however many images build up. Amazon Bedrock and Claude Models on Google Cloud (Google managed) accept only base64 sources.